**Access for users who have no Google identity**

Some organizations authenticate staff through a third-party identity provider (IdP) and don't want to provision Google identities. They can still run Claude Desktop on 3P against Google Cloud's Agent Platform (formerly Vertex AI), without preparing devices, installing the `gcloud` CLI, or deploying a helper script. The first setup step is a Google Cloud workforce pool whose OIDC provider points at the IdP, with the **Vertex AI User** role granted on the project to the pool's principals. This option is in-app Workforce Identity sign-in.